Inference requests served by a workspace have to name a particular user profile once that profile is attached to the workspace. Anthropic's Compliance API keeps a record of the attachment, with the workspace in `workspace_id` and the profile's tagged ID in `user_profile_id`. Someone tracing where that requirement came from can look through the results of `GET /v1/compliance/activities` for the activity type `platform_workspace_user_profile_attached`.